Custom reporting and usage justification are two listed uses of the Claude Code Analytics API. Custom reporting means exporting the daily aggregated data to build executive dashboards and reports for management teams. Usage justification means presenting the metrics inside the company to support Claude Code adoption and to argue for expanding it. Both rely on the same Admin API endpoint and require Admin API credentials.